Yuki, the sole IT person at a design studio, has a form with three empty boxes in front of her and a sticky note holding several long IDs. She isn't sure which ID goes where.

The form is the **Microsoft 365** template under **Remote templates** in Claude Desktop on 3P, which sets up the remote Microsoft 365 connector hosted by Anthropic. Its fields are:

- **Client ID**: the Application (client) ID of the desktop client app that the studio registered in its Entra tenant
- **Tenant ID**: the studio's Directory (tenant) ID
- **Scope**: the string below

```text
api://07c030f6-5743-41b7-ba00-0a6e85f37c17/access_as_user offline_access
```

The ID inside the scope belongs to Anthropic's connector app, not to the studio's client app. FedRAMP and GovCloud deployments use a different connector app ID, which their Anthropic representative supplies for the scope string.